**The blank line in a transparency log checkpoint**

The blank line splits a checkpoint of the Access Transparency transparency log (Compliance API, beta) into signed content and signatures. All bytes above it, the trailing newline of the last body line included, make up the note body. Below it, each signing key contributes one line: an em dash (U+2014), the origin and a base64 value. An illustrative checkpoint with one signer:

```text
axt.anthropic.com/25f6429a-3293-49bf-afed-cb312911554b
1207
C6C4HzGRqDNlbu54LWCvpDX0NcB5DRTmLcjM4u5vWUI=

— axt.anthropic.com/25f6429a-3293-49bf-afed-cb312911554b q83vATBFAiEAvL8m…(base64)…
```